**Keeping file reads inside the session's folders**

A developer may find that Claude's file tools in terminal Claude Code can't open a file located beyond the session's working directories, while a Bash command mentioning that same path produces a prompt first. Both behaviors come from one Enterprise Admin Console setting, **Block reads outside working directories**, which an administrator controls on the **Capabilities** page of **Desktop 3P**.